The `anthropic-beta: ce-plugins-2026-09-01` header is optional on the Claude API's Remove Plugin Installation Setting endpoint, `DELETE /v1/organizations/plugins/{plugin_id}/installation_settings/{target}`. The endpoint accepts the header but does not require it. One condition comes with leaving it out: a request without the beta header must send the `anthropic-version` header. The endpoint is part of the Plugins API, which only Claude Enterprise organizations can use.